**`user_input` under `web_fetch.url_sources`**

`web_fetch.url_sources.user_input` sets whether URLs in the text of user messages may be fetched. It appears in `anthropic_beta_bedrock_agent`, the Anthropic Terraform provider's resource for a Managed Agents agent on Amazon Bedrock, and offers only two options, `all` (the default) and `none`. Its sibling `server_tool_results`, which covers URLs from `web_search` and `web_fetch` results, goes further and also accepts `only` and `except` lists.

```terraform
url_sources = {
  user_input = { none = {} }
}
```